**Q: How should I model state and name options when contributing to anthropic-sdk-typescript? I see both camelCase and snake_case and can't tell which to use.**

The naming depends on where the value goes. Under the style notes in the CLAUDE.md of the Anthropic SDK for TypeScript, options that stay in JavaScript are camelCase, and anything sent to the API as-is keeps its snake_case wire name.

For state, the notes say to model a state that has several cases as one discriminated union, not as parallel maps. When a list of values and a type describe the same thing, derive the type from a single constant, written here as `X`:

```ts
(typeof X)[number]
```

Deriving it this way means the list and the type can't drift apart.